**One cause per diff**

"One cause per diff" is the rule for packaging code changes in a Claude API preserved-thinking migration. On models such as Claude Fable 5.2, a prefix break occurs when a harness edits history already sent and later `thinking` blocks stop matching it. Each cause of such breaks that earns a place in the work becomes its own diff. The rule has two purposes: a revert is clean, and the measured effect can be attributed to that particular fix.